Someone attached a raw request trace to a public bug report for a crossword-clue generator, and the trace holds the Microsoft Entra token of the app's Azure managed identity. That token can be traded at `POST /v1/oauth/token` for an Anthropic access token, so the team needs a way to close the door.

Disable the federation rule, the Workload Identity Federation record that matches the token's claims and maps them to an Anthropic service account. How long the exposure would otherwise last depends on the federation issuer's `max_jwt_lifetime_seconds`: the longer the accepted lifetime, the longer a leaked token remains exchangeable, and managed identities need `86400` seconds.

The rule's matching also matters. A tight match on `oid`, the managed identity's object ID, limits which identities can exchange a token for Claude API access.